# When does **Tunnel OAuth configuration** stay off?

An MCP server behind a Claude Enterprise tunnel needs a route in the tunnel stack and one custom connector in claude.ai, added by an Owner or Primary Owner. If the route exists, the connector is the only work left. The standard connector steps leave the **Tunnel OAuth configuration** setting off, and whether those steps apply depends on the OAuth authorization server.

The standard steps apply directly unless the authorization server is inside your network or has a source-IP allowlist that blocks Anthropic. In either of those situations it needs a route of its own for sign-in, and you proceed by case:

| State of the authorization server | What to do |
| --- | --- |
| It has no route on the tunnel | Set up OAuth sign-in through the tunnel, which replaces the standard steps. |
| It has a route, without split metadata | Set the **Tunnel OAuth configuration**, which replaces the standard steps. |
| It has a route and split metadata | Check the MCP server's metadata document, then use the standard steps. |

For the last row, open the MCP server's `/.well-known/oauth-protected-resource` and look at `authorization_servers`. The hostname of the authorization server's route must be listed. If it is missing, edit the document first, because sign-in can fail without it.

## The standard steps

Send the Owner the connector URL, the authentication settings to pick, and the OAuth client ID if there is one. The Owner then:

1. Goes to **Organization settings > Connectors** and clicks **Add** or **Add connector**.
2. Picks the custom connector option, and **Web** if asked for a type.
3. Enters the URL, checks or enters the name, and chooses the authentication settings.
4. Leaves **Tunnel OAuth configuration** off and clicks **Add**.